The multi-agent-swarm Claude Code plugin's `hooks/agent-stop-notification.sh` delivers its idle message through tmux. The target is the session named in the `coordinator_session` field of the settings file, and the message is sent only if `tmux has-session` finds that session. After typing the text and Enter, the script waits 0.5 seconds and sends a second Enter.

```bash
NOTIFICATION="🤖 Agent ${AGENT_NAME} (Task ${TASK_NUMBER}, PR #${PR_NUMBER}) is idle."

if tmux has-session -t "$COORDINATOR_SESSION" 2>/dev/null; then
  tmux send-keys -t "$COORDINATOR_SESSION" "$NOTIFICATION" Enter
  sleep 0.5
  tmux send-keys -t "$COORDINATOR_SESSION" Enter
fi
```